**Questions and answers about Spellbook's Claude-powered contract tools**

These answers draw on Anthropic's case study of Spellbook, a legal AI company.

**Can a legal team make the agents follow its own standards?**
Yes, through Playbooks. An in-house team codifies its approach to reviewing master service agreements and NDAs, setting out what it negotiates and what it concedes. From then on, Spellbook's agents apply that standard to each new contract.

**What if a changed term affects many documents in a deal?**
Spellbook Associate makes complex edits across many documents at once, so the change ripples correctly through the entire deal. Senior Engineer Jordan Weir explained where the difficulty lies: "If you're editing five documents, it's easy. If you're editing 20, it's harder. If you're editing 20 with a thousand other documents in context, it's harder still."

**What happens to signed agreements when the law changes?**
The library and repository features index a firm's contracts and the questions it always asks of them. With that index, a team holding 10,000 signed agreements can identify the ones to re-evaluate.

**How is customer data handled?**
Zero data retention applies across the product. The agents' reach is also deliberately narrow, with edits confined to specified paragraphs so that a customer's contract can't leak.

**Does Spellbook use Claude internally?**
Its engineering runs fully on Claude Code. Weir said Claude Fable 5 writes a plan, a smaller model such as Sonnet carries it out, and Fable then reviews the results and flags the five or six things to change. He described the additional cost as small, since Fable handles only those discrete steps. Outside engineering, the partnerships lead assembles project plans for potential partners with Fable.